**Allowed content in a browser member `tool_result`**

A `tool_result` is the block an application sends back to answer one of Claude's tool calls. For a member of the browser use tool (`browser_toolset_20260801`), it may contain only three kinds of content block: `text`, `image` and `browser_state`. A `text` block carries acknowledgments or output, an `image` block carries screenshots or zoomed regions, and a `browser_state` block reports details such as a tab's URL and title.